# Error policy: what escapes a custom tool branch in a Managed Agents client

A custom tool in Claude Managed Agents (beta) runs in the developer's code. While dynamic workflow runs progress, the client handles an `agent.custom_tool_use` event in three moves: it confirms that `evaluated_permission` is `"allow"`, passes `event.name` and `event.input` to its own function, and posts a `user.custom_tool_result`. With any other permission value, this branch neither executes nor answers the call.

In the Python version, `call_tool()` is the developer's function and returns text:

```python
case "agent.custom_tool_use" if event.evaluated_permission == "allow":
    result = call_tool(event.name, event.input)
    try:
        client.beta.sessions.events.send(
            session.id,
            events=[{
                "type": "user.custom_tool_result",
                "custom_tool_use_id": event.id,
                "content": [{"type": "text", "text": result}],
            }],
        )
    except anthropic.BadRequestError as error:
        print(f"Answer to {event.name} refused: {error.message}")
```

| Failure | Where it arises | Outcome |
|---|---|---|
| The tool function raises | Before the `try` | Not caught by this handler |
| The server answers the result with a 400 | Inside the `try` | Logged, and the loop continues |
| `send` raises a different error | Inside the `try` | Propagates |

The middle row is tolerated for a specific reason. Each agent in the session works in a thread, and the server can refuse an answer that arrives after it has archived the thread that made the call. A refusal of that kind should not bring down a client that is still following runs, so the tool's name and `error.message` are printed and the next event is read.

The handler is narrow in two ways: it wraps only the `send`, and it names only the bad-request class. TypeScript's `catch` receives every error, so the same policy needs an explicit rethrow as its first line:

```typescript
if (!(error instanceof Anthropic.BadRequestError)) throw error;
```